Four tools, named `search`, `render`, `read_guide` and `price_check`, appear together on a hotel plugin's page in the Claude marketplace. They belong to Wyndham Hotels and Resorts, the plugin with the tagline "Book thousands of hotels," through which users discover destinations and compare hotels within Claude before booking directly with Wyndham Hotels & Resorts.